**Q: Full tool list for Sumsub in Claude?**

The Sumsub integration's Claude marketplace listing shows 18 tools, given here in the listed order:

```
how_to_sumsub
verification_level_list
verification_level_get
questionnaire_list
questionnaire_get
vasp_list
applicant_status_get
applicant_list
applicant_get
applicant_timeline_get
transaction_get
transaction_list
applicant_aml_case_get
applicant_fraud_network_list
applicant_create_individual
applicant_create_company
verification_link_create
feedback
```

Eight of the names begin with `applicant_`, which makes applicants the largest group. Verification levels, questionnaires and transactions each have a pair of tools, one ending in `_list` and one in `_get`. The remaining four are `how_to_sumsub`, `vasp_list`, `verification_link_create` and `feedback`.